**Q: After a teammate's merge, some Claude calls fail instantly with a message about `fallbacks` not being supported with the middleware. Is the API rejecting them?**

No, those requests never reach the API. The SDK raises the error itself before sending anything. It does so when a request includes the `fallbacks` parameter and the client has the client-side fallback middleware, a beta feature that retries refused requests on models you list. The parameter and the middleware do the same job, and the SDK doesn't allow both on one request.

The merge probably brought the two together. Either delete `fallbacks` from those calls and let the middleware handle refusals, or keep the parameter and send those calls through a client that has no fallback middleware.